An IT administrator at a two-site machining company is asked where the shop map went after the manager uploaded it, and whether the image file is kept somewhere. With Anthropic's claude-for-manufacturing plugin, the drawing itself is never stored. Only what was read from it is kept, such as the zones, the machine labels and their positions.

That information, called the floor layout, is stored inside the plant profile, with one section per site. It travels with the profile on the plant setup page, which every skill brings in with this command:

```
plant_setup.py find
```

Because the layout rides along with the profile, later reports from the `daily-production-report` skill can draw each machine's figures in place in any new task without anyone uploading the floor plan again.